**Sending a first message once the Zoom command channel is ready**

To greet other participants over the Zoom Video SDK command channel, the Linux example in the Zoom plugin (anthropics/knowledge-work-plugins) waits for a successful connection and then broadcasts `{"type":"hello"}`. A failed connection sends nothing, though the outcome is recorded either way through `OnConnectResult` on the example's `CommandHandler` helper. This logic sits in the delegate's `onCommandChannelConnectResult(bool isSuccess)` override. Messages travelling the other way are relayed to the helper's `OnCommandReceived` method by a second override, `onCommandReceived`.

```cpp
m_cmdHandler->OnConnectResult(isSuccess);
if (isSuccess) {
    // Channel ready — safe to send commands now
    m_cmdHandler->SendToAll("{\"type\":\"hello\"}");
}
```

```cpp
m_cmdHandler->OnCommandReceived(sender, strCmd);
```